About 90 seconds is the time that Conor Burke, CTO of Inscribe, gives for one of his company's Claude-powered agents to complete four tasks. In that span, he said, it can spot fraud in images and PDFs, run KYC and KYB checks to verify an applicant's details, surface risky transactions, and produce risk reports that can be audited. This member of Inscribe's AI Risk Agents suite is called the AI Fraud Analyst.